A nonprofit's volunteer tech helper adds the organization's agent server to claude.ai as a connector, and the connector reports that it failed to connect.

The server is the HTTP mode of the TypeScript MCP server for Claude Managed Agents, from anthropics/claude-quickstarts (`managed-agents/mcp-server-typescript`), which claude.ai reaches over the network. When it returns HTTP 401, or the connector shows "couldn't connect", the quickstart lists three causes: the URL is wrong, the server is not reachable, or the token doesn't match. The token is the bearer token set as `MANAGED_AGENTS_MCP_TOKEN`, and the server answers a wrong one with a bare 401 and never logs it. The helper checks the URL, confirms the server is reachable over the network, and compares the connector's token with the server's.